Beatriz, a freelance translator, has asked Claude Opus 5.5 to model her retirement across many scenarios. She also has a client proposal due this afternoon, and she finds herself staring at the running analysis, unsure whether she can leave it.

She can move on. Financial modeling runs across many variables and scenarios, and while it does, Claude lets her start another task from the sidebar for other work. There is no need to keep checking the first task: the dot or icon beside it in the sidebar changes when it needs her attention. Beatriz opens a new task for the proposal, glances at the sidebar now and then, and returns to the financial analysis once its indicator changes. Before she acts on any strategy in the results, she should review it with a qualified financial professional.